**My `/model` picker in Claude Code says "Org default" on the Default row, but my coworker's shows a different model with the same label. Why?**

The label doesn't tell you the scope. Claude Code shows the organization default model's name in the Default row tagged Org default both when a Claude Enterprise admin set it for the whole organization and when they set it for a custom role. A role default covers that role's members and outranks the organization-wide one, so you and your coworker may simply hold different roles. If a member has several roles with different defaults, the most capable of those models applies. Organization defaults require Claude Code v2.1.196 or later.